`client.beta().sessions().events().streamStreaming(session.id())` opens the SSE event stream of a Claude Managed Agents session in the Anthropic Java SDK's beta API. On a reconnect, the call sits in the header of a try-with-resources block and runs before the history is listed. From that moment the stream buffers live events, and the client reads them after it finishes paging through the past ones. Iterating the stream directly needs Java SDK 3.3.0 or later.

```java
try (var stream = client.beta().sessions().events().streamStreaming(session.id())) {
    // Open and buffering from here on
    for (var past : client.beta().sessions().events().list(session.id()).autoPager()) {
        // record each past event's id
    }
    for (var event : stream) {
        // skip recorded ids, handle the rest
    }
}
```